Uploading a leave spreadsheet or adding entries through `/employment-legal:log-leave` are the two options Claude is told to offer an attorney when Anthropic's employment-legal plugin has nothing to check leaves against. That situation arises only when there is no connected HRIS (human resources information system) and also no register file at `~/.claude/plugins/config/claude-for-legal/employment-legal/leave-register.yaml`. This prompt is step two in the instructions of the plugin's `leave-tracker` skill.